Giving several Claude Tag workspaces or channels an identical set of GitHub repositories is the job of a bundle, while choosing repositories place by place is done on the GitHub page of Claude Tag admin settings. A repository doesn't have to be in a bundle before it can be granted. Whatever the Claude GitHub App's installations reach is offered in three spots: the GitHub page, a bundle's page, and the workspace's or channel's own page.